The managing director of a small company in Dublin has a draft record of a board meeting and no lawyer to review it before adoption. He is not legally trained and doesn't know where to look for one.

The board-minutes skill in the corporate-legal plugin of Anthropic's claude-for-legal repository answers this at its gate for non-lawyers adopting minutes. Anyone who needs an attorney, solicitor, barrister or other authorised legal professional is told to contact the professional regulator for a referral service.

The regulator depends on the jurisdiction. In the US it is the state bar. In England & Wales it is the SRA or the Bar Standards Board. In Scotland, Northern Ireland, Ireland, Canada and Australia it is the Law Society. Elsewhere, the skill points to the jurisdiction's equivalent. For the director in Dublin, the listed body is the Law Society.